Marisol runs the build tooling for a small game studio. She wanted to see how other people make Claude Code run their own scripts automatically, and she wondered whether any examples she found would count as Anthropic's official advice.

The place to look is the `claude-code/hooks/` directory of the GitHub repository anthropics/claude-code-playground. It is set aside for Claude Code hook examples, meaning scripts that are registered through a `settings.json` snippet, and it is organized as one folder per hook. That layout lets Marisol read a single hook without sorting through the others.

As for official advice, the repository's `claude-code/README.md` says that these setups show how people on the team actually configure Claude Code, and that they are "personal setups shared as-is, not recommendations." For how hooks work, the hooks README points to the Claude Code hooks documentation at https://docs.claude.com/en/docs/claude-code/hooks.